A fallback credit can have an amount of zero even when its token was redeemed. Fallback credit is the Claude Platform beta in which a refusal carries a token, and a retry on another model (the fallback model) redeems it so that cached tokens are billed as cache reads instead of writes. One case that yields zero is a fallback model whose cache already holds the prompt.